A trivia-game backend calls Claude Opus 4.8 on Claude API version `2023-06-01`. To "leave sampling wide open," the developer sets `top_p` to 1 and gets a 400 error, which is puzzling because the field's description allows 0.99 or more.

On this API version, Claude 4.7 and later models and Claude Mythos Preview accept a single value for each of two sampling parameters: `temperature` must be 1, and `top_p` must be 0.99. `top_k` isn't accepted. Anything else produces a 400 error. For Claude 4.7 and later, that includes a `top_p` of 1, whatever the description suggests.

The backend can drop the sampling fields, or send exactly this value:

```json
{"top_p": 0.99}
```

Adding `temperature` alongside it would fail too, because a request with both fields returns a 400 error.